Workspace coverage determines whether the Claude API exports OpenTelemetry spans for a workspace's traffic. Each destination, which holds your observability platform's OTLP endpoint and the credentials for it, covers certain workspaces. A workspace produces API spans only when some destination covers it and that destination is enabled. Coverage doesn't take effect instantly: once a destination begins covering a workspace, that workspace's spans can need up to a minute to show up.